Code that reads `results_url` from the creation response of a Claude batch finds `null`, since processing has only begun. The same holds for `ended_at` and `cancel_initiated_at`. What is available at that moment is an `id` such as `msgbatch_01HkcTjaV5uDC8jWR4ZsDV8d`, a `processing_status` of `"in_progress"`, and two timestamps, for example `created_at` `"2024-09-24T18:37:24.100435Z"` with `expires_at` `"2024-09-25T18:37:24.100435Z"` one day later. The Message Batches API identifies this object with `type` `"message_batch"`.